# Code review: a task-creating request with the wrong metadata key

The change under review implements the task design of SEP-1686, the Model Context Protocol (MCP) proposal created 2025-10-20. That proposal records the experimental tasks feature of the `2025-11-25` specification and omits later protocol changes. The submitted message is meant to start a task, but it is incorrect:

```json
"params": {
  "_meta": {
    "modelcontextprotocol.io/related-task": {
      "taskId": "786512e2-9e0d-44bd-8f29-789f320fe840"
    }
  }
}
```

**Comment 1: change the key.** Creation requires `modelcontextprotocol.io/task` inside `params._meta`. The `modelcontextprotocol.io/related-task` key, whose value has the form `{"taskId": "..."}`, is what the proposal's `tasks/get` and `tasks/result` examples carry in `_meta`, in both requests and responses.

**Comment 2: consider `keepAlive`.** The field is optional (MAY). It expresses how long after completion the requestor, meaning the sender of the request, would like the task results to be kept. With both comments applied, the message becomes:

```json
"params": {
  "_meta": {
    "modelcontextprotocol.io/task": {
      "taskId": "786512e2-9e0d-44bd-8f29-789f320fe840",
      "keepAlive": 60000
    }
  }
}
```

**Comment 3: the ID is in the right hands.** Supplying `taskId` in the outgoing request is correct. Under SEP-1686 the requestor generates the task ID, and that ID uniquely identifies the task.

**Comment 4: avoid naming this the client path.** The requestor role is not tied to clients. Depending on the direction of communication, a server can also be the party that augments a request with a task, so naming the code after the requestor role describes it more accurately.